**I look after usage for our Claude Enterprise account, and a colleague told me that whatever Claude pulls back from a web search counts toward it. Is that correct? And what does the feature actually do?**

Your colleague is right. Anthropic's Claude changelog entry of December 16, 2026 says, "Search results count toward usage." The feature itself does two things: it lets Claude search the web, and it lets Claude read linked pages. This matters for anyone tracking usage because the same entry says web search is on by default for new Enterprise organizations and would turn on January 15, 2027 for existing Enterprise organizations that haven't saved a setting for it. Organizations with HIPAA or CMEK, and those on K-12 programs, aren't affected.